**Retrying a workload authorization grant**

Workload authorization grants (WAG) are a beta Claude Managed Agents feature in which Anthropic signs a grant, a short-lived JWT, and trades it for an MCP server access token. After a failed call, sending the session another message tries again. If the authorization server refused the grant, however, Anthropic backs off before it sends another one, and the backoff covers new sessions as well. Replacing the `wag` credential is the way to request a new token immediately.